**We're comparing Claude 5-generation models for an extraction job. Which IDs can I put in the test if I need schema-following responses?**

Structured outputs on Claude Platform, which make responses follow a schema you supply, are supported on these models:

- Opus: `claude-opus-5-6`, `claude-opus-5-5`, `claude-opus-5`
- Sonnet: `claude-sonnet-5-6`, `claude-sonnet-5-5`, `claude-sonnet-5`
- Haiku: `claude-haiku-5-5`
- Fable: `claude-fable-5-2`, `claude-fable-5-1`, `claude-fable-5`
- Mythos: `claude-mythos-5-2`, `claude-mythos-5-1`, `claude-mythos-5`, `claude-mythos-preview`

Several Claude 4-series models, such as `claude-opus-4-8`, are supported as well. If your comparison includes Claude 5.5 or an earlier model, note that Anthropic provides separate guidance for those, titled "Structured outputs on Claude 5.5 and earlier", and read it before running the test.